A metric has fallen and nobody knows why, two segments need comparing over time, stakeholders expect a formal data report, or a person just needs one figure looked up. Anthropic's Data Analyst plugin directs all four of these needs to the same skill, `/analyze`, which takes the question in natural language. "What's driving the drop in conversion rate?" is one sample question the skill gives.